# Questions and answers: data handling for Claude search results

Search results on Claude Platform are `search_result` content blocks. An application uses them to pass its own documents to Claude, each with a source and title, so that Claude can cite them as it cites web search results.

**Is the feature eligible for zero data retention?**
Yes. Search results have eligible status for zero data retention (ZDR). The status carries one qualification: restrictions apply to Covered Models.

**What about HIPAA?**
Search results are also eligible for HIPAA readiness. The HIPAA status is simply "Eligible", and the note about Covered Models is attached to the ZDR status.

**Which endpoint do these statuses cover?**
The applicable endpoint is `/v1/messages` with a `search_results` source. Note the spelling: this source is written in the plural, while the content block's `type` value is the singular `search_result`. No other endpoint is listed for the ZDR and HIPAA eligibility of this feature.

**If every model supports search results, does ZDR apply to every model without limits?**
Those are separate matters. Availability is universal, since `search_result` blocks can be used with any Claude model. ZDR eligibility is subject to the Covered Models restrictions, so a model can support the feature and still fall under them.

**How do search results reach that endpoint?**
A Messages API request can carry the blocks in either of two places. One is a tool result returned by a custom tool, and the other is the content of a user message.